# `type` and `bundle_target_id` in the Detach Bundle response

`type` and `bundle_target_id` are fields of `BetaClaudeTagDeletedBundleTarget`, the object that the Claude API's beta Claude Tag Detach Bundle endpoint returns after detaching a Bundle from a Slack channel or workspace. `type` has the value `"bundle_target_deleted"`. `bundle_target_id` is a string, and it reports the identifier that the Bundle Target had before the detach.